Match footage takes a while to tag, so a football coaching assistant lets Claude look up player statistics in the meantime. The tagging often finishes just as Claude asks for another lookup. The developer's Python code keeps the finished tags aside for a separate request, which adds a round trip.

The assistant uses async tools on the Claude Messages API. A slow call gets a `running` result first, and a late result, which is a further `tool_result` for the same call, arrives afterward. Anthropic's example Python loop doesn't hold ready results back: whenever it answers tool calls, late results that are ready go in that same message.

```json
[
  {
    "type": "tool_result",
    "tool_use_id": "toolu_05",
    "content": "Passes completed: 41"
  },
  {
    "type": "tool_result",
    "tool_use_id": "toolu_01",
    "content": "Job 6: tagging finished, 212 events.",
    "status": "completed"
  }
]
```

Claude receives the statistic and the tagging outcome in one request.